**Fields in the Get Deployment example response**

Get Deployment (`GET /v1/deployments/{deployment_id}`, Claude Managed Agents beta) returns a deployment, meaning a configured instance of an agent. Anthropic's example response contains these fields: `id` (such as `depl_011CZkZcDH3vPqd7xnEfwTai`), `type` (`"deployment"`), `name`, `description`, `status` (such as `"active"`), `agent`, `environment_id`, `vault_ids`, `initial_events`, `resources`, `metadata`, `schedule`, `budget`, `async_tools` (such as `{"type": "disabled"}`), `paused_reason`, `archived_at`, `created_at` and `updated_at`.